**Refresh token nears expiry next month. Who do I coordinate with, and what's the runbook?**

Coordinate with someone who holds the Admin or Billing role in the customer's Claude organization, and agree on a time before touching anything. In Linked billing (Claude Platform OAuth, beta), billing through the connection stops from the unlink until your new code exchange succeeds. For a connection that has a refresh token:

1. Unlink the customer if their profile shows **Linked**.
2. Send them to approve with their existing user profile and the same scope, `offline_access` included.
3. Replace the earlier `connection_id` and OAuth tokens in your store with the new ones.

After that, the profile reads **Linked** again.